# Questions about what stays the same in `anthropic` Python SDK 1.x

**We are still on Python 3.9. Will an install suddenly break?**
No. For a 3.9 interpreter, `pip` goes on selecting the last 0.x release of the `anthropic` Python SDK. The project meets 1.x only after it moves to a newer Python.

**Do the extras have new names?**
They do not. `anthropic[bedrock]`, `anthropic[vertex]` and `anthropic[aiohttp]` are written exactly as before.

**Must we migrate to Pydantic v2 first?**
That migration is not required, since 1.x supports Pydantic v1 as well as v2.

**Does `DefaultAioHttpClient()` still need `httpx-aiohttp`?**
Not in 1.x. The SDK now includes the aiohttp transport itself, and the `aiohttp` extra installs the `aiohttp` package alone. Remove the `httpx-aiohttp` pin if that client was its only reason to exist.

**Is `httpx2` a different API to learn?**
It is the maintained fork of `httpx`, API-compatible, with matching classes and behaviour. Edits are needed only for `httpx` objects that you give to the SDK or get back from it. Arguments such as `timeout=30.0` and `max_retries=3` are plain values and stay untouched.

**Did the SDK's HTTP helper classes change?**
`anthropic.Timeout`, `anthropic.DefaultHttpxClient`, `anthropic.DefaultAsyncHttpxClient` and `anthropic.DefaultAioHttpClient` are all unchanged and already rest on `httpx2`. Favour them when they allow a module to import neither `httpx` nor `httpx2`.

**Is our custom transport also safe to leave alone?**
No. Subclasses of `httpx.BaseTransport`, the inner `httpx.HTTPTransport()` that a wrapper calls, `httpx.Auth` flows and `event_hooks` annotations all move to `httpx2`. A wrapper that still delegates to the old transport returns old `httpx.Response` objects to the SDK.